**Early messages missing after bringing a cloud session home**

Fatima spent a long afternoon in a Claude Code cloud session, then pulled it onto her laptop to finish locally. Scrolling back, she could not find the early discussion about her database design.

Her session had been compacted, meaning older messages had been replaced by a summary. She loaded it with teleport, available as `/teleport` or from the shell:

```bash
claude --teleport
```

When a compacted cloud session loads from its last compaction, the messages that compaction summarized aren't in the local copy. Claude Code 2.1.311 (October 26, 2026) improved both `/teleport` and `claude --teleport` to warn when this happens. The release added the warning only, and the summarized messages are still absent locally. When Fatima sees it, she knows why the early conversation is missing from her laptop.